**How to Apply Two Advanced Prompting Techniques: Prefilling and Chain of Thought**

Anthropic's article "Best practices for prompt engineering for 2026," dated November 10, 2025, treats prefilling and chain of thought prompting as advanced techniques. It says such techniques shine when building agentic solutions, working with complex data structures or breaking down multi-stage problems.

**Step 1: Cover the core habits first.** The article presents five as the foundation: be explicit and clear, provide context and motivation, be specific, use examples, and give the model permission to express uncertainty.

**Step 2: Prefill when the output's shape matters.** Prefilling is writing the start of the AI's response yourself so that it guides format, tone or structure. The listed uses are enforcing JSON, XML or other structured formats, getting straight to content without a conversational preamble, holding a specific voice or character, and controlling how the reply begins. For API usage, the article showed a messages list that ends with an assistant turn containing an opening brace:

```
messages=[
    {"role": "user", "content": "Extract the name and price from this product description into JSON."},
    {"role": "assistant", "content": "{"}
]
```

The article said the AI would continue from that brace and output only valid JSON. It named no model version for this example.

**Step 3: Approximate prefilling in chat interfaces.** There, the article suggested a very explicit instruction: "Output only valid JSON with no preamble. Begin your response with an opening brace."

**Step 4: Ask for reasoning when the analysis is complex.** Chain of thought (CoT) prompting requests step-by-step reasoning before the model answers. Anthropic recommends it for complex analytical tasks that benefit from structured thinking.